**`request_uri` lifetime and the missing error redirect**

`request_uri` is issued by the pushed authorization request (PAR) endpoint of Claude Platform OAuth (beta), lasts 10 minutes, and works once. After it expires or has been used, `auth.claude.com` displays an error page and does not redirect the browser. Your app therefore receives no `error` parameter on its redirect URI for this failure. To recover, send a new pushed authorization request to `https://auth.claude.com/v1/oauth/par` and start the flow from the beginning.